**Where longer text between tool calls goes on Claude Opus 5.6**

Between tool calls, Claude Opus 5.6 handles text according to its length. A remark of a sentence or two comes back in a `text` block. Anything longer counts as a progress update, and under default Messages API settings it is not visible. Progress updates and the model's reasoning are both concealed for the same reason: unless the request changes the default, the `thinking` blocks come back empty.